# Questions and answers about `ant apply`, code review, and `claude-lock.json`

**How does `ant apply` relate to code review?**
`ant apply` is a command in the ant CLI, a command-line interface, for managing agents as code. Anthropic's changelog entry of September 3, 2026 said that agents could now change "through the same review as your code." The agents and their related resources are described in files in a team's repository, so an edit to an agent is an edit to a file that reviewers can examine.

**What is `claude-lock.json`?**
It is the lockfile that `ant apply` writes. The developer does not have to author it, since the command produces it.

**Should the lockfile be committed?**
Yes. Anthropic's instruction is to commit `claude-lock.json` to the repository. The purpose is to have later runs of `ant apply` update the same resources. The outcome that committing it avoids is a later run creating new ones.

**Does that apply only to runs on a developer's own computer?**
No. Anthropic names two places where later runs may happen: a local machine and CI, meaning continuous integration. The committed lockfile is meant for both.

**Where does the feature sit in Anthropic's changelog categories?**
Its account type is listed as API and its surface as CLI. The department given for it is Engineering.